**Q: More context is always better, so I'm planning to paste our whole engineering handbook into CLAUDE.md for Claude Code. Any reason not to?**

Yes. Keep CLAUDE.md under a page. Claude reads the entire file at the start of a session, so every line in it occupies context. Anything stale takes up that context and gives nothing back.

CLAUDE.md is meant to hold what a new joiner would need on day one: the build, test, and lint commands, the conventions that matter, and the things Claude keeps getting wrong. Pull those items out of the handbook and leave the rest where it is. As the team adds corrections over time, remove entries that have gone stale so the file stays within the page.